**When to start looking for a replacement model**

The owner of a small bakery drafts her supplier emails and weekly menus with Claude. She has seen an announcement that the model she uses is being phased out, and her plan is to ignore it until the model is gone and sort things out afterwards.

Anthropic suggests the opposite timing. Once a Claude model deprecation is announced, users are advised to experiment with newer models as soon as possible. The aim is to identify the best alternative prior to retirement, the point at which users lose access to the old model.

So this week, while her familiar model still answers, she can give her usual menu and email requests to the newer Claude models and see which one suits her. Early testing is one of several transition strategies, and Anthropic expects a combination of them to help in most cases.